# Change review: turning off unused models in an Enterprise organization that uses Claude Tag

**Proposed change.** Under **Model access** on the **Models** page (`claude.ai/admin-settings/models`), turn off Claude Sonnet 5, Claude Opus 5, and one older model. The author notes that no Claude Tag (Claude in Slack) scope names Claude Sonnet 5 or Claude Opus 5 in its **Model** setting, and that one channel names the older model. A scope is a channel, a workspace, or the organization.

**Claude Sonnet 5: keep it on.** In channel sessions and routines (scheduled work), a permission checker reviews every action Claude is about to take, and it runs on Claude Sonnet 5 even when no scope selects that model. With the model off, the checker blocks actions it would normally allow, API calls for example. The exception is an action named by an auto mode allow rule, a rule that pre-approves actions in a scope's sessions.

**Claude Opus 5: keep it on.** A task that uses a member's personal connectors, the ones set up in that member's own account, passes through checks that run on Claude Opus 5. The model of the member's thread makes no difference. Claude declines such tasks for as long as Claude Opus 5 is off.

**The older model: acceptable, with known effects.** On Enterprise, a model turned off for the whole organization leaves the lists in Slack, and Claude turns down requests to switch to it. The channel that names it keeps working, because Claude starts its sessions on a fallback model that remains on. The footer of the first reply shows which one. Claude declines only if every fallback is also off.

**Verdict.** Resubmit with the older model only.